Ingrid looks after a reporting API and wants to refuse `format=raw`. A tester asks what happens with `format=csv&format=raw` or `x=1;format=raw`, and she can't say which value the server would use.

Servers read some queries differently, so a request hook on Claude Code's self-hosted Agent Proxy, the executable named `request` that can block or answer requests, should reject ambiguous ones. If a rule checks the query, the hook blocks, before parsing, any query that has:

* a raw `#` or `;`
* a byte above `0x7F`
* a broken percent escape

If a rule checks a parameter, the hook also blocks a query that repeats that parameter. Ingrid's hook exits with code 2, which returns a 403, for both of the tester's examples: one repeats `format`, and the other contains a raw `;`.